Both data handling items for Claude Managed Agents, a beta product, read "not eligible," yet only one of them carries an exception. HIPAA ineligibility spans every Managed Agents sub-feature. Zero data retention (ZDR) is the item with the carve-out, so the carve-out should be read as a statement about ZDR. It is the exception for self-hosted Managed Agents under Legacy ZDR.